**Q: I left the frontier Claude model out of my cost search grid because it looked too expensive. Is there ever a reason to go back and try it?**

Yes, one: the extension trigger. The frontier tier sits above the model-tier × effort grid as an extension. Probe its low-effort cell before stopping when two things hold: the top row's low-effort cell failed the quality floor, and that row's passing cells cost about what the extension tier would.

This is the walk's sole upward move. It is also the only way to recover a tier that the cost-plausibility screen (the up-front projection deciding which tiers enter the grid) excluded by mistake. Project that tier's cost effort-matched: its token prices times a token profile measured at low effort.